Developers who expect a confirmation step before a Claude Managed Agents (beta) agent sends a request to an external site will not get one out of the box. With `unrestricted` networking in a cloud sandbox, a `bash` command that contacts the internet executes with no approval and no pause. The cause is the agent toolset's permission policy, which defaults to `always_allow`.